**Looking up one conversation from a saved ID**

Lena's ticketing integration stores the ID of the agent conversation attached to each ticket. To show its title on the ticket page, her code lists every conversation and loops until the ID matches.

The Python Agent SDK has a direct lookup, `get_session_info(session_id: str, directory: str | None = None) -> SDKSessionInfo | None`. It reads the metadata for a single session by its UUID without scanning the full project directory, which is useful when an ID from a previous run is already at hand. The call is synchronous and returns immediately. Omitting `directory` searches all project directories. If the session isn't found, the result is `None`, so Lena checks it before reading any property.

```python
from claude_agent_sdk import get_session_info

info = get_session_info("550e8400-e29b-41d4-a716-446655440000")
if info:
    print(f"{info.summary} (branch: {info.git_branch}, tag: {info.tag})")
```